Nevis expects the average advisor using its Claude-powered wealth management platform to save more than five hours per week. The company expects that, over time, this should enable advisors to double the number of clients they can serve, going from 100 to more than 200 while maintaining the highest levels of service. Both figures appear in Anthropic's case study as expectations for the platform.